**Briefing: Zoom Contact Center API paths that break the expected pattern**

Guessing a path by analogy can fail in several places in the Zoom Contact Center API. The cases below come from the endpoint inventory in the Zoom plugin for Claude, in Anthropic's knowledge-work-plugins repository.

*Singular versus plural.* An inbox's email notification is updated at the singular path `PATCH /contact_center/inboxes/{inboxId}/email_notification` (`Updateaninboxemailnotification`). The list comes from the plural `GET /contact_center/inboxes/{inboxId}/email_notifications` (`Getinboxemailnotificationlist`).

*Deletion on the collection.* The single-inbox path `/contact_center/inboxes/{inboxId}` is listed with GET (`getInbox`) and PATCH (`inboxUpdate`) but without DELETE. Inboxes are deleted at `/contact_center/inboxes` (`inboxesDelete`), the same path that lists them with GET (`listInbox`) and creates one with POST (`inboxCreate`).

*Underscore versus slash.* `GET /contact_center/flows_entry_points` (`ListentryPoints`) lists entry points with no flow ID. It is separate from `/contact_center/flows/{flowId}/entry_points`, where one flow's entry points are listed (GET, `ListFlowEntryPoints`), added (POST, `AddFlowEntryPoints`) and removed (DELETE, `RemoveFlowEntryPoints`).

*Methods for flow actions.* Publishing a flow is `PUT /contact_center/flows/{flowId}/publish` (`PublishFlow`). Exporting one is `GET /contact_center/flows/{flowId}/export` (`ExportFlow`).

*Notes without create or delete.* The Notes tag offers two lists, `GET /contact_center/engagements/notes` (`notes`) and `GET /contact_center/engagements/{engagementId}/notes` (`engagementNotes`), plus GET (`getNote`) and PATCH (`noteUpdate`) on `/contact_center/engagements/{engagementId}/notes/{noteId}`. Those four are all that the inventory lists under the tag.